A data analyst named Tomás has the Admin role on an Enterprise plan. His billing provider expects its key in an `X-Api-Key` header, and he has been pasting that key into chat messages so Claude can use it in Claude Code cloud sessions.

A network secret on his own Anthropic-hosted cloud environment replaces the pasting: the key is stored outside the VM, and Anthropic's agent proxy adds it to requests. With the Admin or User role on a Team or Enterprise plan, the steps are:

1. Select the environment's **Network secrets** row.
2. Select **Add secret**.
3. Fill in **Host** with one host, such as `api.example.com`.
4. Choose a **Secret type**: **Token** for a key sent in a request header, or **Username and password**.
5. Select the form's **Add secret** button.

Tomás picks **Token**, pastes the key in the **Token** field, and changes **Header** from `Authorization` to `X-Api-Key`.